Every FHIR search should be able to deliver its results page by page, and the response should be a Bundle, the resource that holds the results, carrying links for moving between pages. That requirement applies to all search results without exception, and it is worded as a MUST in the FHIR pagination reference of the `fhir-developer` skill. The skill ships in Claude for Healthcare, an experimental Anthropic plugin published in the anthropics/healthcare repository on GitHub.